A proof in the openshell-policy quickstart (anthropics/claude-quickstarts, NVIDIA OpenShell) shows that a policy allows no binary, host, port, method or path that its ceiling, the signed network limit, does not allow, for the rule shapes the prover models. It says nothing about query strings, headers, bodies or traffic after an upgrade, and nothing about what the agent did with a request that was allowed. Because it compares two files, a ceiling written by the person who writes the policy, or equal to the policy, proves nothing.